Why would a delay of a few minutes in a background process matter? A quality assurance manager hears that question from her director and needs a concrete reply. Sachin Malhotra's September 2026 account of Anthropic's test selection service gives one. There, a "listener" records results from every CI run, and a "selector" uses that history to choose tests for each pull request. According to Malhotra, 20 minutes of listener lag can mean tens of thousands of test updates not applied to the selector. He lists three consequences. If a bad change is merged, a test starts failing for everyone else and causes multiple unnecessary investigations. If a dependency starts flaking (failing intermittently), flaky reds block merges. If a test is fixed or newly added, it does not run until the listener catches up, risking a regression.